A backend developer's offboarding script retires a departing vendor's sign-in rule for Claude. It logs only the HTTP status, so when a run shows 403 she cannot tell what kind of refusal it was.

The Claude API's beta Archive Federation Rule endpoint, `POST /v1/organizations/federation_rules/{federation_rule_id}/archive`, archives a federation rule, which binds an external OIDC identity to Anthropic. It lists one specific error code, `sandbox_egress_restricted`, returned with HTTP status 403. The code is the value of `error.details.error_code` in the response body, so her script should parse the body and log that field alongside the status.

The endpoint can also return the Claude API's general HTTP errors, so the handler needs a fallback for failures that do not carry this code. The request itself requires an OAuth access token with the `org:admin` scope, and Admin API keys are not accepted.